The `last_error` message in the delivery health of `anthropic_telemetry_destinations`, a data source in the Anthropic Terraform provider, describes the most recent failed delivery to a telemetry destination. Four things never appear in it: the endpoint's response body, a header value, a network address, and TLS details. Anthropic's OpenTelemetry export guide explains the likely cause of each error.